Developers adding instructions to a running Claude Managed Agents session do not have to restate the agent's original prompt, and they cannot remove it either. The prompt from the agent definition's `system` field remains in place, and the new material arrives alongside it as a `role: "system"` turn in the session's system context. This additive behavior belongs to the `system.message` event, which is available on supported primary models such as Claude Sonnet 5.5 and later and is rejected on unsupported ones such as Claude Sonnet 5.